`"permission_policy": { "type": "auto" }` selects the `auto` policy when it is placed in the `default_config` of `agent_toolset_20260401`, the built-in toolset of Claude Managed Agents (beta `managed-agents-2026-04-01`). Under `auto`, a tool call can pause and wait for approval. The right answer to a paused call is `deny` whenever nobody is watching the run. Replying `allow` to every paused call should never be done.

```json
"default_config": { "permission_policy": { "type": "auto" } }
```